**Calling an authenticated service without showing the model the key**

An agent often has to call a service that requires a secret, while the secret itself stays out of the model's direct reach. Claude Managed Agents (beta) handles this by substitution: the sandbox holds a stand-in value, and the real one is swapped in as an HTTPS request leaves for a permitted host. Protection ends if the service returns the secret, as a header-echoing endpoint does. The feature is the environment variable credential, stored in a vault, and self-hosted sandboxes cannot use it.